Two ID formats can identify the External Storage that receives an Anthropic Workspace's safeguards data. The usual one begins with the prefix `estrg_`. The other applies through Claude Platform on AWS to storage with a `provider_config.type` of `aws`, and it is the bucket's ARN, `arn:<partition>:s3:::<bucket_name>`, with `<partition>` standing for the partition of the region that holds the bucket. In the Anthropic Terraform provider, the ID goes in `inference_data_privacy.safeguards_storage.external.external_storage_id` on `anthropic_beta_workspace`.